**How do I rearrange the new side menu in Claude for iOS, or turn it off?**

My iPad app now mirrors my desktop sidebar, though not exactly.

**Answer:** That menu appears for people who have Claude's new look (beta); it requires iOS 26 or later and the latest app version, and it's rolling out gradually. Touch and hold an item to move it up, down, or into a section, which is a group under your own heading. Projects you've added to a section appear with your pins, and apps don't appear in sections. For older chats, tap "View all" or "Show more." To turn the menu off, switch back to the old look on your computer.